**Copyright License and Patent License Compared: claude-tag-plugins CLA v2.2**

A Contributor to Anthropic's claude-tag-plugins project grants two licenses under the Individual Contributor License Agreement (CLA) v2.2. Both go to Anthropic and to recipients of software distributed by Anthropic, and both are perpetual, worldwide, non-exclusive, no-charge and royalty-free. They differ in other respects. In the table, "the Work" means any of the products that Anthropic owns or manages.

| | Section 2: copyright | Section 3: patent |
|---|---|---|
| Revocability | Irrevocable | Irrevocable except as Section 3 itself states |
| Permitted acts | Reproduce, prepare derivative works of, publicly display, publicly perform, sublicense, distribute | Make, have made, use, offer to sell, sell, import, otherwise transfer |
| Object | The Contributions and derivative works of them | The Work |

The patent license carries a limit on scope. It reaches only patent claims that the Contributor can license and that are necessarily infringed, either by the Contribution alone or by its combination with the Work to which it was submitted.

Section 3 also contains a termination rule. An entity may institute patent litigation, which includes a cross-claim or counterclaim, alleging that a Contribution or the Work constitutes direct or contributory patent infringement. In that event, any patent licenses granted to that entity under the agreement for that Contribution or Work end as of the date the litigation is filed.

Outside what is licensed to Anthropic and its software recipients, all right, title, and interest in the Contributions stays reserved to the Contributor. The CLA says that the Contributor's rights to use their own Contributions for any other purpose are unchanged, and that the agreement exists for the protection of the Contributor, Anthropic and Anthropic's users.